**I want to check a hillclimb paired comparison by hand. Walk me through the arithmetic?**

A `PairedDelta` in the hillclimb state schema (v2) compares a variant with a reference case by case. For each case present in both, average the variant's reps (repeated runs), average the reference's reps, and subtract the reference from the variant. `mean` is the average of those deltas, and `n` counts the cases used.

Take three cases, with `baseline` as the reference:

- Case A: `v1` scores 8 and 6 (mean 7), `baseline` scores 5 and 5 (mean 5), so the delta is 2.
- Case B: `v1` scores 6 and 6, `baseline` scores 7 and 5, so the delta is 0.
- Case C is present only in `baseline`, so it's excluded.

That gives `mean` = 1 and `n` = 2.